**Q: What is the "Chatway" thing in the Claude marketplace?**

It is a plugin. Its full listed name is "Omnichannel Customer Support - Chatway", and its purpose is to let you manage omnichannel customer support in Claude with Chatway. "Omnichannel" here means handling conversations from several channels together: the plugin's listing names website live chat, WhatsApp Business, Facebook Messenger, Instagram DMs and email, all answered from one shared inbox. Chatway is described in the listing as a customer service helpdesk, so the plugin is the way to work with Chatway support from inside Claude.